Omitting `authorization_token` from a `github_repository` resource has different results for private and public repositories in Claude Managed Agents (beta). A private repository fails to clone, and the failure comes after the session has been created. A public repository clones normally without a token, and the agent is able to commit in its clone, but `git push` fails. This Python resource has no token:

```python
{"type": "github_repository", "url": "https://github.com/org/repo"}
```